Analyzing RNA and surface proteins together, as a CITE-seq experiment calls for, is a multi-modal task, and totalVI is a model for it. Anthropic's knowledge-work-plugins repository on GitHub has a step-by-step guide to this kind of analysis. The guide belongs to the Bio-Research plugin, a package for life science researchers, and sits among the references of that plugin's scvi-tools skill under the file name `citeseq_totalvi.md`.